**Q: Am I right that our actual commercial rate numbers never end up in the Claude for Manufacturing setup file?**

Yes. The plant setup file, which holds the `## Plant context` block, never holds a rate value, and `plant_setup.py render` refuses one. The lines under its `### Commercial rates` heading carry only each rate's state. Rates have their own artifact: the `## Plant rates` block in the file at `rates_path`, read by the skills that price. The private `Plant rates: <company>` page carries that file byte for byte, but the readable view on that page also shows each rate's state and never the number.